**`claude-runner.service`: user, command and ordering**

`claude-runner.service` is the example systemd unit for a Claude Code self-hosted runner behind the self-hosted Agent Proxy (public beta), on Debian or Ubuntu on x86-64. Root saves it as `/etc/systemd/system/claude-runner.service`. It runs as the `claude` user and group, requires `claude-runner-egress.service`, and starts after that unit and `network-online.target`. The relevant lines:

```ini
[Unit]
Requires=claude-runner-egress.service
Wants=network-online.target
After=claude-runner-egress.service network-online.target

[Service]
User=claude
Group=claude
ExecStart=/usr/local/bin/claude self-hosted-runner --environment-secret-file /etc/claude/environment-secret --base-dir /workspace --capacity 1
```